**Q: Can someone paste a curl command for pulling one Claude Tag Slack channel? I'd like to test from my terminal before writing any code.**

This calls the Claude API's beta Get Slack Channel endpoint:

```bash
curl https://api.anthropic.com/v1/organizations/claude_tag/slack_channels/$ID \
    -H 'anthropic-version: 2026-10-21' \
    -H 'anthropic-beta: experimental-claude-tag-2026-10-21' \
    -H "Authorization: Bearer $ANTHROPIC_API_KEY"
```

Set two shell variables first. `ID` is the channel's identifier, which starts with `slch_`, and `ANTHROPIC_API_KEY` is your API key, passed as a Bearer token in the `Authorization` header. Since this command has no `include_inherited` query parameter, the `settings` in the response are the ones that the channel itself stores.